**One task in my Claude Code project is heading the wrong way. How do I get into it and halt it? I can't find a cancel button.**

Open its thread, the session running that task. Click the thread in the project conversation or click its row in the **Threads** tab, and it opens in the Overview pane. The control you want is **Stop**, which replaces the send button while the thread is working. Clicking it interrupts the thread.

From the same view you can read Claude's messages and see what the thread is working on now, steer the task by writing in the thread's own message box, and answer a permission prompt the thread is waiting on. Projects are a public beta on Pro, Max, Ultra, Team, and Enterprise plans.